Couples using a wedding-planning app can tap a button to see what the planning agent wrote down about seating. Today the backend starts a whole new agent session just to ask it to recite that note, which is a roundabout way to read a few lines of text.

The note lives in a memory store, the beta feature of Claude Managed Agents that carries information across sessions, and the backend can read it directly. Fetching one memory with `GET /v1/memory_stores/{memory_store_id}/memories/{memory_id}` returns its full content. In the Python SDK, with `store` as the store and `mem` as the seating note:

```python
retrieved = client.beta.memory_stores.memories.retrieve(
    mem.id,
    memory_store_id=store.id,
)
print(retrieved.content)
```

The memory ID comes first, and the store ID goes in `memory_store_id`. Code that sets beta headers explicitly sends `agent-memory-2026-07-22` on this call, except on Amazon Bedrock, where memory store requests use `managed-agents-2026-04-01`.